Reviews of a plant-care chatbot turned sour last week, and the product owner asks for a quick inventory: which assistants exist, what revisions each has been through, and which conversations have been run. The developer's own notes are incomplete.

Claude Managed Agents (beta) has a list endpoint for each question:

```
GET /v1/agents                       # ListAgents
GET /v1/agents/{agent_id}/versions   # ListAgentVersions
GET /v1/sessions                     # ListSessions (paginated)
```

ListAgents returns the agents, which are saved configurations. The ID of the plant-care agent then goes into ListAgentVersions to get that agent's versions. ListSessions covers the conversations, and because it is paginated the report has to walk through the pages.

In Python and TypeScript the calls are `client.beta.agents.list`, `client.beta.agents.versions.list` and `client.beta.sessions.list`. Go uses `Agents.List`, `Agents.Versions.List` and `Sessions.List` under `client.Beta`. The SDKs send the `managed-agents-2026-04-01` beta header on these calls.